**Only Anthropic's Claude Tag plugins can be added: a likely cause**

Suppose a Bundle accepts plugins that Anthropic publishes for Claude Tag but rejects ones your organization owns. That pattern fits an organization with skills turned off in claude.ai, since only the first kind is exempt from that setting. The beta Claude Tag API (Claude Enterprise only) checks it for each newly added plugin as the Skills condition, and a plugin that fails draws a `400` response carrying `plugin_not_available`.